When `.github/demo.tape` in anthropics/anthropic-cli changes, or the examples shown in it change, the demo GIF heading the README is to be recorded again. The contributing guide for the `ant` CLI gives `./scripts/record-demo` as the command for this:

```sh
$ ./scripts/record-demo
```

The GIF is produced from that tape file by VHS, a tool hosted at github.com/charmbracelet/vhs.